**Q: I've shipped plenty of Python, but I'm new to the Computer-Use Demo in claude-quickstarts. I take it `ruff` is the only quality check I need to run?**

Not quite. Ruff handles linting and formatting for the Computer-Use Demo, but the repository's CLAUDE.md guide lists separate tools for type checking and tests. Types are checked with `pyright`, and the tests run under `pytest`. The four commands, in the order lint, format, typecheck and test, are:

```bash
ruff check .
ruff format .
pyright
pytest
```

When you want just one test, give `pytest` the file path and test name:

```bash
pytest tests/path_to_test.py::test_name -v
```

Replace `path_to_test.py` and `test_name` with the file and test you want.